The `oss-review` skill in Anthropic's ip-legal plugin (claude-for-legal repository) lists the licenses that materially matter for each way of deploying software. For SaaS, where users reach a hosted service over a network, it names AGPL because of its network trigger, permissive-license attribution in any UI, and SSPL, BUSL or Elastic if the software is being repurposed as a competing service. For a distributed binary, meaning compiled code shipped to users, it names GPL, LGPL, MPL and EPL, all of which trigger on distribution, plus permissive attribution.